The kiosk software at a tool-rental shop is written in C#. It sends a customer's typed request and a JSON schema to `claude-opus-5-6`, gets back a response holding a list of content blocks, and now has to pull usable data out of that list.

Under structured outputs on the Claude API, the response follows the raw schema and the JSON sits in a text content block. After `await client.Messages.Create(new MessageCreateParams { ... })`, the Claude C# SDK pattern takes three steps. `.Select(block => block.Value)` unwraps each block, `.OfType<TextBlock>().FirstOrDefault()` keeps the first text block, and `JsonSerializer.Deserialize<JsonElement>` from `System.Text.Json` parses that block's `Text`.

```csharp
if (response.Content.Select(block => block.Value).OfType<TextBlock>().FirstOrDefault() is { } textBlock)
{
    var rental = JsonSerializer.Deserialize<JsonElement>(textBlock.Text);
    Console.WriteLine(rental);
}
```

In this snippet, `response` is the awaited result of the call, and `rental` ends up as a `JsonElement`.